The Whimsical plugin for Claude, which creates and edits diagrams and docs, is used by connecting a Whimsical account. Its listing in the Claude marketplace gives the instruction in two sentences: "Connect with your Whimsical account. A free account is supported." A user who has only a free Whimsical account can therefore make the connection.